**Where in the YAML config do I put the encryption key for stored credentials on self-hosted Claude Managed Agents?**

Nowhere in the file. `store.credentials_encryption_key` is environment only, and the server won't start if the setting appears in its settings file. Pass it as the variable `CMA_STORE__CREDENTIALS_ENCRYPTION_KEY`.

The value is 32 random bytes encoded in base64, and with `store.backend: postgres` the server uses it to encrypt the credentials it stores in the database. The Docker Compose and Kubernetes installs set it for you. A `postgres` server with no key refuses to start unless `store.allow_unencrypted_credentials` is `true`. Losing or overwriting your only copy of the key means losing the credentials it encrypted.